Short pages in the Claude Tag API (beta, Claude Enterprise organizations only) don't signal that a list is finished. A page of Slack channels may contain fewer channels than `limit`, or even zero, while the response still includes a `next_page` cursor pointing to more. Code that pages manually should keep requesting until the cursor is absent, shown as `"next_page": null`, regardless of how many items each page held.